**Reviewing a PR that adds `allowed_hosts` and `allow_package_managers` to an `anthropic_beta_environment` "just in case". Keep them?**

Only if the job needs them. For a Claude Managed Agents cloud environment with limited networking, the starting point in the Anthropic Terraform provider (beta) is an empty `limited` object:

```hcl
resource "anthropic_beta_environment" "dev" {
  name   = "my-dev-env"
  config = { cloud = { networking = { limited = {} } } }
}
```

Both `cloud` and `limited` are type names used as keys, which is how this provider writes tagged objects. Three additions are available: `allowed_hosts`, `allow_package_managers` and `allow_mcp_servers`. Ask the author which work depends on each one, and remove any that has no answer. The resource's page on the Terraform Registry documents the arguments.